Channel memory in Claude Tag is filled by telling Claude, in Slack, to remember something. A user tags `@Claude` and states the convention:

```text
@Claude remember for this channel: reports go out as tables
```

Claude then keeps that instruction for the channel and reads it in every session there, so the convention outlasts the thread where it was given. Repository conventions are a separate matter and belong in `CLAUDE.md`.